**For a report on stale plugins, which fields tell me that members are being held on an older release?**

Three fields on the plugin object in the Claude Enterprise Plugins API describe version state. `served_version_id` is the version members are served, `latest_version_id` is the newest stored version, and `served_version_pinned` says whether the served version is pinned. Here is a plugin pinned to an earlier version, as it appears in a list response:

```json
{
  "served_version_id": "pluginver_01Km7tL4pR9xF5sU2zV3jP6q",
  "served_version_pinned": true,
  "latest_version_id": "pluginver_01Jd5sK2nQ8wE4rT6yU1iO3p"
}
```

Both IDs carry the `pluginver_` prefix. The version in `latest_version_id` is stored but not served, so this plugin belongs in your report: the pin is `true` and the two IDs differ.